When was a tunnel's CA certificate registered, and when does it expire? The Tunnels API, a research preview in the Claude API, answers both with RFC 3339 datetime strings in the `BetaTunnelCertificate` object. Registration time is in `created_at`. Expiry time is in `expires_at`, and code reading that field has to handle `null`, the value for a certificate that does not expire.